A chess-coaching app has a collapsible panel labeled "How the coach reasoned." On Claude Opus 5.6 the panel is always blank: the code reads `block.thinking` and gets empty text.

Nothing is broken. In the Claude API, the `display` setting inside `thinking` governs whether thinking blocks carry text. On Fable 5/5.1/5.2, Mythos 5/5.1/5.2, Opus 4.7+, and Sonnet 5+, its default is omitted, which leaves the thinking text empty. Receiving the text is an opt-in, made with `display: "summarized"`. In the TypeScript SDK:

```typescript
const response = await client.messages.create({
  model: "claude-opus-5-6",
  max_tokens: 16000,
  thinking: { type: "adaptive", display: "summarized" },
  messages: [{ role: "user", content: "Why is 1. e4 a popular opening?" }],
});
```

With that setting, blocks of type `"thinking"` hold summarized reasoning that the panel can show.